Technicians at an electronics repair chain photograph circuit boards, and an assistant reads the part markings and writes diagnostic scripts. Since it moved from Claude Sonnet 4.6 to Claude Sonnet 5, the usage report shows noticeably higher token counts for prompts whose text never changed.

The cause is the tokenizer, which splits text into billable tokens. Claude Sonnet 5 uses a new one that produces about 30% more tokens than Claude Sonnet 4.6 for the same text. A prompt that counted as 10,000 tokens now lands near 13,000, so cost estimates and length limits should be recalculated.

The model still suits the job. Claude Sonnet 5, an earlier Sonnet, offers near-Opus quality on coding and agentic work and high-resolution vision (2576px) for small markings, with a 1M context window and 128K max output.